**Has anyone at IFS Nexus Black explained why safety matters so much in their work with Claude?**

Kriti Sharma, CEO of IFS Nexus Black, addressed it in Anthropic's customer story on IFS Nexus Black. "We're working in environments where safety and compliance aren't optional," Sharma said. "If you don't build AI safety-first in our world, lives are put at risk." IFS Nexus Black builds AI-powered software for manufacturing, field service, energy, aerospace and defense. The story adds Anthropic's own view of the fit: Anthropic's commitment to safe and reliable AI aligns with the operational requirements of industries in which system failures have severe consequences.